**I never know how to word these requests. What should my first message to Claude say when I attach a gene expression dataset?**

Cover three things: what the attached dataset is, what your focus is, and which outputs you want. For example:

> The attached single-cell dataset describes gene expression differences between adult and pediatric liver samples, with a focus on the immune system. I want to focus on the parenchymal cells and the differences between adult and pediatric liver. First go through the differentially expressed genes and create a heatmap, then identify pathways or sets of genes enriched in each sample.

This prompt tells Claude that your interest differs from the dataset's original focus, and it names concrete deliverables in order.